Claude ignores the channel-specific instructions in a menu-planning channel that a restaurant chain's kitchen and purchasing teams both use from separate workspaces of one Slack Enterprise Grid. The developer reads the channel with the Python SDK, and the expected instructions are there:

```python
import anthropic

client = anthropic.Anthropic()

channel = client.beta.organization.claude_tag.slack_channels.retrieve(
    "slch_011CZkZmRt4vNq8sHbYw2KdX",
    include_inherited=True,
)

print(channel.settings.instructions)
```

This is a known gap in the Claude Tag API, which is in beta and limited to Claude Enterprise organizations. Normally `include_inherited=True` returns the settings that apply in a channel, combined from the channel, its workspace and the Slack defaults. When a channel is shared across Grid workspaces, though, Claude might use only the Slack defaults, no matter what the response contains.

The Slack defaults are the organization-wide values set in claude.ai, so the developer compares Claude's replies in the shared channel with those values.